The GitHub repository anthropics/claude-code appears in a link to the Claude mobile app (iOS or Android) with `%2F` in place of its slash:

```
repo=anthropics%2Fclaude-code
```

Prompt text gets the same treatment, so "Fix the failing test" becomes `q=Fix%20the%20failing%20test`, with `%20` standing for each space. Both follow one rule for the `claude://` links that open Claude Code in the mobile apps, for accounts that have Claude Code access: all parameter values must be URL-encoded.